A second attestation to the same control in Security posture in claude.ai overwrites the stored fields, such as the value (Completed, Accepted risk, or Failed), the time and the attesting account. The earlier comment, the written answer saved with the first attestation, can be kept, replaced, or deleted. All of this depends on the save going through. When the control has a hidden comment, one saved before comment-blocking data-handling settings applied, the Security posture page usually refuses the save to protect that comment.